**`client.skills()` in the Anthropic Rust SDK**

`client.skills()` exposes four methods for skills in the Anthropic Rust SDK. `create` calls `POST /v1/skills` and `retrieve` calls `GET /v1/skills/{skill_id}`; either one returns a `Skill`. `list` calls `GET /v1/skills` and returns `Page<Skill>`. `delete` calls `DELETE /v1/skills/{skill_id}` and returns `DeletedSkill`.

```rust
client.skills().create(p).await   // p: SkillCreateParams -> Skill
client.skills().retrieve(p).await // p: SkillRetrieveParams -> Skill
client.skills().list(p).await     // p: SkillListParams -> Page<Skill>
client.skills().delete(p).await   // p: SkillDeleteParams -> DeletedSkill
```